Prompt-deciphering is what an eval ends up scoring when its hard-looking cases are merely worded obscurely. The number then reflects how well a model decodes the phrasing. When reviewing sampled cases in an eval that compares Claude models, prompts or configurations, ask whether the challenge lies in the problem or in the wording. Where the wording is the obstacle, state the problem plainly and let the problem itself be hard.